**Can someone show the full `multiagent` argument for a lead that uses a low-cost worker and can also clone itself?**

Here it is for Claude Managed Agents (beta) in the Python SDK, where `worker` is an agent you already created on a cheaper model such as `claude-haiku-5-5`. Pass it to the lead's `client.beta.agents.create` call:

```python
multiagent={"type": "multiagent_20261001",
            "subagents": {"type": "enabled",
                          "predefined_agents": [worker.id, {"type": "self"}],
                          "inline_agents": {"type": "disabled"}},
            "workflows": {"type": "enabled",
                          "predefined_agents": [worker.id],
                          "inline_agents": {"type": "disabled"}}}
```

The `subagents` roster holds the worker and `{"type": "self"}`, which stands for copies of the lead with the same model, system prompt and tools, minus the ability to delegate further. The `workflows` list, used for runs that handle work with many pieces, names only the worker. Inline agents are disabled in both places.